**Q: MCP connector: tool returns a chart image. How do I get Claude to receive it, and where does it show up in the response?**

Send the `mcp-client-2026-11-21` beta header. Anthropic launched images from MCP tools in beta for the MCP connector on December 18, 2026. With that header on your Claude API request, Claude receives the images that an MCP tool returns, such as your chart. The response includes those images in the `mcp_tool_result` block, so your application can read them from there. The feature launched as a beta, and it depends on that header being present.